A location on a webpage can be given to the Claude API's browser use tool either as a pixel position in the viewport or as a reference to an element found by `read_page` or `find`. Your application tells them apart by reading `type`: `"coordinate"` comes with integer `x` and `y`, and `"ref"` comes with a value such as `"ref_2"`. These are the `CoordinateTarget` and `RefTarget` shapes of the `target` parameter in `browser_toolset_20260801`. A Python stub handler branches on them:

```python
def click(target):
    if target["type"] == "ref":
        return f"clicked {target['ref']}"
    return f"clicked at ({target['x']}, {target['y']})"
```